Owen's Go service summarizes very long meeting transcripts with Claude. His code switches on the reason each response ended, and he wants a separate branch for the case where a transcript plus the answer outgrows what the model can hold at once. Today such cases would land in his generic `default` branch.

A stop reason is the value that tells why a response ended, and the Anthropic Go SDK (anthropic-sdk-go) has one for this situation: `model_context_window_exceeded`. The SDK added it in version 1.60.0, released on 2026-07-23.

Owen should upgrade to 1.60.0 or later and add a case for `model_context_window_exceeded`, spelled exactly that way. What the branch does is his design decision; he plans to split the transcript into smaller parts and send them separately.